**I always assumed built-in slash commands in Claude Code were only for me to type. Can Claude run any of them itself?**

Some of them, yes. The Skill tool, which Claude uses to invoke skills, also exposes a few built-in commands, and `/init` and `/security-review` are among them. The assumption does hold for others: built-in commands such as `/compact` aren't available through the Skill tool, so Claude can't call them that way. Whether Claude can reach a built-in command through the Skill tool therefore depends on the individual command, not on the fact that it is built in.